**What happens on a self-hosted Agent Proxy if its key expires or someone revokes it?**

Anthropic refuses an Agent Proxy key that is wrong, expired, or revoked, and the proxy's readiness endpoint, `/readyz`, answers 503. To see it, run this on the proxy's machine as the proxy's account:

```bash
curl http://127.0.0.1:8081/readyz
```

The endpoint can keep answering 200 for up to 90 seconds after the proxy's heartbeats to Anthropic start to fail, so the 503 may lag. What you do next depends on whether the key may have leaked. If it may have, follow the procedure for responding to a leaked Agent Proxy key. Otherwise, replace the Agent Proxy key and then restart the proxy.